An omitted containment location looks to a reader like "none there" when the truth may be "not checked." For that reason, every one of the five containment locations gets an entry in the nonconformance report (NCR), even when its quantity is zero. The same report must cite the requirement that was violated and give quantity and location; when the requirement cannot be located, the chain blocks instead of making one up. Claude receives these instructions from the `inspection-to-capa` skill in the Claude for Manufacturing plugin.